The tau2-bench patch in Anthropic's eval-audit-and-sweep skill changes every `generate(...)` call in `src/tau2/agent/llm_agent.py` so that it merges in `_sweep_extra_kwargs()`, the helper that reads thinking and effort from environment variables:

```python
**{**self.llm_args, **_sweep_extra_kwargs()}
```

All three agent classes need the change: `LLMAgent`, `LLMGTAgent` and `LLMSoloAgent`. A `replace_all` on `**self.llm_args,\n        )` is the easiest route. User-simulator and judge paths are unaffected, as they sit in other modules. About 15 pre-existing Pyright diagnostics appear when the file is touched; they have nothing to do with the patch and can be ignored.